`CLAUDE_CODE_SKIP_FAST_MODE_NETWORK_ERRORS=1` is the Claude Code environment setting that restores fast mode when `/fast` reports "Fast mode is currently unavailable" behind an LLM gateway. It works for both causes of that message: an `ANTHROPIC_BASE_URL` pointing at the gateway together with a gateway-issued `ANTHROPIC_API_KEY` that isn't in Anthropic API key format, and `CLAUDE_CODE_DISABLE_NONESSENTIAL_TRAFFIC` being set. The variable changes only the client-side availability check, so the API can still reject fast mode requests if the organization has the feature disabled.

```bash
export CLAUDE_CODE_SKIP_FAST_MODE_NETWORK_ERRORS=1
```